**Filter bar in the tres-asset-balance-validation report**

The filter bar is a row of buttons in the report that the tres-asset-balance-validation skill builds when it compares TRES Finance wallet balances with DeBank. It filters the report by status, with seven buttons: All, Match, Minor, Major, Missing, Untracked and Position. Only the HTML version of the report includes it; the PDF version has no filter bar. The skill belongs to the TRES Finance plugin for Claude Code.